**sql-queries: day-of-week extraction**

The sql-queries skill, in the Data Analyst plugin of Anthropic's knowledge-work-plugins repository, gives a different day-of-week expression for each of four dialects. For two of them it also notes the numbering: PostgreSQL returns 0 for Sunday, and BigQuery returns 1 for Sunday. Snowflake has a dedicated function, and Redshift uses `DATE_PART`.

```sql
EXTRACT(DOW FROM created_at)        -- PostgreSQL, 0=Sunday
EXTRACT(DAYOFWEEK FROM created_at)  -- BigQuery, 1=Sunday
DAYOFWEEK(created_at)               -- Snowflake
DATE_PART('dow', created_at)        -- Redshift
```